A new customer success associate is puzzled by two contacts at an account. One works in the product constantly and fills in satisfaction surveys. The other decides who gets time with the leadership team. Neither seems to be the buyer, and he wonders whether they matter. The Common Room plugin's Contact Signals Interpretation Guide answers through its Spark persona classification, a list of five contact roles.

An End User is a primary product user who influences renewal through NPS (Net Promoter Score) and feedback. That describes the first contact, whose survey answers and comments bear on the renewal. A Gatekeeper controls access and must be navigated carefully, which describes the second. The associate pays attention to the End User's scores and feedback as renewal approaches, and takes care in how he approaches the Gatekeeper when he needs access.